`.mcp.json` is the JSON file, placed at the root of a Cowork plugin, that configures the plugin's MCP servers. Server definitions go under an `mcpServers` key. Anthropic's create-cowork-plugin skill lists three server types: stdio, which is a local process; SSE, a remote server using the server-sent events transport; and HTTP, a remote server using the streamable HTTP transport. A minimal file looks like this:

```json
{
  "mcpServers": {
    "asana": {
      "type": "sse",
      "url": "https://mcp.asana.com/sse"
    }
  }
}
```